Disk space is running low on a shared lab workstation, and Elena, who administers it, wants to see how much room each saved agent conversation takes up. Her first attempt at adding up the sizes produced `NaN`.

The TypeScript Agent SDK reports size through `fileSize`, a field on the `SDKSessionInfo` metadata objects that `listSessions()` returns. The value is the session file's size in bytes. It is only populated for local JSONL storage and is `undefined` otherwise, so its type is `number | undefined`, and adding an `undefined` value to a running total gives `NaN`.

```typescript
import { listSessions } from "@anthropic-ai/claude-agent-sdk";

const sessions = await listSessions();
let totalBytes = 0;
for (const s of sessions) {
  if (s.fileSize !== undefined) totalBytes += s.fileSize;
}
console.log(totalBytes);
```

Elena's total now counts only the sessions that report a file size.